Consider a report template with six sections, where the prompt describes bullet style and heading case only while discussing the introduction. Sent to Claude Sonnet 5, that description is not quietly extended to the five remaining sections. The cause is the model's more literal instruction following, which is especially pronounced when the Claude API's effort parameter is at a lower level. The fix is to spell out the scope, for instance with "Apply this formatting to every section, not just the first one."